A volunteer who looks after a community theatre's website wants AI help working directly on the site's files from her terminal, and she needs to know what to type to get started.

The tool is Claude Code, a command-line tool that analyzes stylesheets across a codebase and implements fixes directly in the files. Anthropic's article "Build responsive web layouts" (October 10, 2025) gives two commands. The first installs it through npm:

```
npm install -g @anthropic-ai/claude-code
```

The second launches it and is run inside the project:

```
claude
```

The article notes that Claude Code requires npm installation and API access, unlike Claude.ai, which is accessible from any browser with no installation. Once it is installed, the article says, a user describes the layout issues, and Claude Code scans the stylesheets and identifies viewport-specific problems.